**`scored: false` in a two-arm plugin eval**

`scored: false` marks a grader that Claude Code's `claude plugin eval` left out of the score in a two-arm run, where each case runs both with the plugin (the with-arm) and without it (the without-arm). It applies to checks that can never pass without the plugin, such as "the skill was invoked". These graders are excluded in both arms and reported in the with-arm only as pass/fail indicators. Counting them would push the without-arm toward zero and inflate `Δ`, the with-arm score minus the without-arm score.